The `content` array of a Claude response sets the execution order for a batch action, which is several computer use `tool_use` blocks returned in one turn by `computer_toolset_20260801`. The application runs them sequentially as they appear and halts at the first failure, leaving the remaining actions unexecuted. The reason is dependency: later steps usually rely on earlier ones, as when `type` enters text into whatever the preceding click focused. Skipped blocks still require a `tool_result`.